Sources & Uses, Operating Model, Debt Schedule, and Returns Analysis are the four parts of the standard Leveraged Buyout (LBO) template stored at `examples/LBO_Model.xlsx`. That file is the fallback when a user has attached no template. Claude first asks whether the user has a specific LBO template in mind and offers the standard one if not; the file is then copied and filled with the user's assumptions. This procedure is set out in the lbo-model skill, part of the model-builder agent plugin in Anthropic's GitHub repository anthropics/financial-services.